The address claude.ai/design belonged to the separate site for Claude Design until Anthropic closed that site on December 14, 2026. Anthropic's stated reason was that designing no longer needs a separate site, since Claude Design now works inside Claude. A person who visits claude.ai/design after the closure finds that it opens Claude.